Students using a scholarship-finder want help working through application sites: opening listings, reading deadlines, filling in search forms. Everything happens inside webpages. The developer's prototype runs on Claude Haiku 4.5, and he wonders whether a tool exists for this kind of work.

The browser use tool fits, since it handles tasks inside webpages. Its identifier is `browser_toolset_20260801`. Among these two models, only Claude Haiku 5.5 supports it; Claude Haiku 4.5 doesn't. The prototype therefore has to change models first, which on the Claude API means:

```json
{ "model": "claude-haiku-5-5" }
```

One caution applies if the prototype sends the `fine-grained-tool-streaming-2025-05-14` beta header: a request carrying that header with a toolset entry returns a 400 error. Setting `eager_input_streaming: true` on each user-defined tool that needs fine-grained streaming replaces it.